# Reference: formatting Claude Approvals comment commands

Claude Approvals, which posts the **Claude Approvals** check on GitHub pull requests, takes commands from comments. Two rules apply to a person using any of them: the command goes in a new comment on the pull request, and the commenter needs write access to the repository. If a 😕 reaction appears on the comment, the command wasn't carried out in full.

Each command also has its own placement rule.

| Command | Placement | Effect |
| :- | :- | :- |
| `@claude approvals rerun` | Alone on the first line | Evaluates the latest commit again. Classifiers can run again, and are billed |
| `@claude approve` | The comment's only text | Can count as your approval of the latest commit, for the Claude Approvals check |
| `@claude approvals resolve <ids>` | Alone on the first line | Can close the findings with those IDs |

**Rerun on a fork.** For a pull request from a fork, read the change before anything else. Then add the latest commit's full SHA after the command, and put nothing else in the comment.

**Naming a commit when approving.** Adding a full SHA to `@claude approve` names the commit that you approve. A pull request from a fork requires the SHA.

**Resolving findings.** The resolve command works only if the `findings` list in the policy names you. It accepts from one to eight finding IDs:

```text
@claude approvals resolve f-1a2b3c4d
```